**Q: Did older error reports from Claude for M365 ever contain document text?**

They could. Until November 2026, the error reports that Claude for M365 sent to Sentry under a Claude account sign-in also included the text of the error and the names of files, skills, and connectors. That material could include conversation and document content.

The add-in now removes the error text, a failed tool's input, and those names from the fields known to carry them before a report is sent. That filter matches field names, so it does not catch such text in a field it does not name. The November 2026 date applies to reports from Claude account sign-ins.